**A coworker told me the Celigo connector for Claude has tools for both EDI and file storage. True?**

Your coworker is right. The Celigo connector for Claude has two tools for EDI (electronic data interchange): list_edi_profiles and list_edi_transactions. Both are listing tools, one for profiles and one for transactions. It also has two storage tools: get_storage_file_download_url, named for getting a stored file's download URL, and cancel_storage_upload, named for cancelling an upload. All four appear in the Tools list of Celigo's listing in the Claude marketplace on claude.com, where the connector is presented for use with Celigo's integrator.io automation platform.